Hiro, a school business manager, wants to start one specific saved routine in Claude for Outlook instead of waiting for Claude to pick it. He also noticed that the choices he saw earlier in PowerPoint don't all show up in Outlook, and he suspects a fault.

The routines are Skills, reusable task recipes, and any Claude for M365 add-in lets him invoke one directly. He types `/` in the sidebar, reads the Skills available for the app he is in, and selects one. Skills that aren't relevant to the current app are excluded from this list, so the list can differ between apps.

Sign-in method matters too. Skills enabled in Claude settings are available with a direct Claude account sign-in, but not through a third-party platform such as Google Cloud Vertex AI.